Two paging mistakes can break a poller for Anthropic's Safety Cases API (beta, Compliance API), whether it lists Safety Cases or Safety Notices. One is quitting at a page with few or no results, which can skip later pages. The other is saving the paging value for tomorrow's run, although it works only inside one list result and is refused with a 400 error if the filters or order differ. Both come down to `next_page`: send it back as `page`, stop only when it's `null`, and don't carry it across runs.